Route planning for a school bus fleet takes a while, so the developer's recovery code simply waits after any agent error for the running calculations to finish. One morning it waits on calculations that no longer exist.

The planner uses Claude Managed Agents (beta, header `managed-agents-2026-04-01`) with async tools, where the agent's scripts make its tool calls. Waiting suits most stops, the halts of a turn that leave scripts open. It doesn't suit an `exhausted` error, meaning a `session.error` event whose `retry_status` has type `exhausted`, that occurs because the thread isn't allowed to run or to use its model. That error doesn't count as a stop. The server ends that thread's scripts and closes their calls. The recovery code should look for results with `is_error` set to `true`: `agent.tool_result` for built-in tools, `agent.mcp_tool_result` for MCP tools, and `user.custom_tool_result` for custom tools.